**How to find the right call at each stage of a Zoom Scribe batch job**

The Zoom plugin, a partner-built Claude plugin in Anthropic's knowledge-work-plugins repository, lists the Scribe endpoints of the Zoom AI Services API in its AI Services reference. These steps match batch-job tasks to the operations in that list.

1. **Settle authentication first.** The reference states that this API uses a Build-platform JWT, which differs from the standard OAuth-centric paths in most Zoom REST API product areas. It points to `authentication.md` for the details.

2. **Use the base URL.** The base URL is `https://api.zoom.us/v2`. The canonical OpenAPI JSON for the API is at https://developers.zoom.us/api-hub/ai-services/methods/endpoints.json.

3. **Submit the job** with the operation `submitBatchAsr`:
```
POST /aiservices/scribe/jobs
```

4. **See the batch jobs** with `listBatchJobs`, which uses the same path and a different method:
```
GET /aiservices/scribe/jobs
```

5. **Check one job's status** with `getBatchJobStatus`, where `{jobId}` is the placeholder that identifies the job:
```
GET /aiservices/scribe/jobs/{jobId}
```

6. **List the job's files** with `listBatchJobFiles`:
```
GET /aiservices/scribe/jobs/{jobId}/files
```

7. **Cancel the job**, if it is no longer wanted, with `cancelBatchJob`:
```
DELETE /aiservices/scribe/jobs/{jobId}
```

The status and cancel operations share a path template, so the HTTP method decides between them: GET reads the status and DELETE cancels the job.